`ant apply .` creates the resources of the four Claude Managed Agents self-hosted poller demos in Anthropic's claude-quickstarts repository from files: the agent under `agents/`, the environment under `environments/`, and, in `docker-memory/`, the memory store under `memory_stores/`. It records their IDs in `claude-lock.json`, which the scripts read. Running it again after a file is edited updates the same resources. The one manual step is the environment key, which the developer mints in the Console for the environment that `ant apply` created.